**The "no response" row**

"No response" is the text that the `supplier-quote-request` skill puts in the comparison row of a supplier that has sent no bid. The row also gives the due date and the number of days past it. According to the supplier-bid contract in Anthropic's claude-for-manufacturing plugin, that supplier is never marked "declined" and is never dropped from the comparison.